**Keeping a short status at the bottom right of Claude Code**

A mod author who wants a few words to stay visible next to the Claude Code prompt has a spot at the terminal's bottom right. Two conditions come first: Claude Code must be v2.1.331 or newer, and a terminal session must use fullscreen rendering, enabled by running `/tui fullscreen` at the prompt. Width is limited, and the mod's `ui.render` hook reads the limit in columns from `e.props.maxColumns`. The render site for this spot is named `BesidePrompt`.